**Laptop fans spin up during an embedded meeting**

Priya builds the web portal for a small language school, where lessons run as Zoom meetings inside the page. Teachers report that their laptops get hot and the video stutters, and she doesn't know where to start looking.

A starting point is "Web: Performance and CPU (Meeting SDK)", a reference in the Zoom plugin for Claude. That plugin, which helps plan, build and debug Zoom integrations, lives at `partner-built/zoom-plugin` in Anthropic's knowledge-work-plugins GitHub repository. The reference file is `skills/meeting-sdk/web/references/web-performance-cpu.md` within the plugin.

Its opening claim narrows Priya's search: common "meeting web" questions boil down to resource usage and rendering constraints. It then works in three steps: clarify the integration, apply general levers, and run practical checks on the page around the meeting.